While writing a disaster-recovery plan for a dairy cooperative's agent server, an engineer reaches the line "restore Sunday's backup" and asks what happens to the milk-routing agent that was frozen on Tuesday.

On a self-hosted Claude Managed Agents server, the freeze would be gone. A pause request that's newer than the backup is lost in a database restore, and so is a forced stop that's newer than the backup. Agents can then work again.

The plan therefore lists every pause and forced stop made since the backup was taken, and it doesn't assume that any of them survived. Reading the agent's status shows where it stands, as in this Python SDK example:

```python
client = Anthropic()

agent = client.beta.agents.retrieve("agent_local_011CYm1BLqPXpQRk5khsSXrs")
print(agent.to_dict().get("status"))
```

A paused agent shows a `status.type` of `paused`.